**`serverToolUses` on a mod's `turn.step` hook**

`serverToolUses` was added to the result of a mod's `turn.step` hook in Claude Code 2.1.290, released October 5, 2026. It holds the tool calls that the API ran itself, namely the advisor. Every call in it comes with five details: its id, its name, its input, its start and its end.